**Does "two retries" in the Anthropic C# SDK mean two requests in total or three? I'm estimating the worst case for a failing call.**

Three. By default, when a call to the Claude API hits a retryable error, such as a 429 or a 5xx response, the SDK retries up to two times. Add the original try and you get at most three attempts in all.

The `MaxRetries` property counts the retries, so the first try comes on top of whatever number you assign:

```csharp
using Anthropic;

AnthropicClient client = new() { MaxRetries = 3 };
```

With this client, a retryable failure can be retried three times after the initial request. For your estimate, remember that the SDK also waits between one attempt and the next.